**Q: In a Claude eval hill-climbing loop, is the failure-analysis subagent supposed to stick to prompt wording?**

It doesn't have to. The analyzer, the subagent that reads train transcripts and proposes each round's change, may suggest a different lever entirely, such as a tool description or an API parameter, in place of another wording of the same sentence. This is acceptable especially in early rounds, because exploring where the headroom is can be worth a round by itself. Tell the analyzer so explicitly when you brief it. The proposal still has to stay within the agreed scope and away from anything on the off-limits list, and it is still one change per round.